**Reading a temporary upload step by step (Claude API Go SDK)**

The listing below sends a PDF to the Claude Files API with a limited lifetime. It uses `client.Files` with no beta header, which works in Go SDK 1.65.0 or later.

```go
report, err := os.Open("report.pdf")
if err != nil {
    log.Fatal(err)
}
defer report.Close()

temporary, err := client.Files.Upload(ctx, anthropic.FileUploadParams{
    File:             anthropic.File(report, "report.pdf", "application/pdf"),
    ExpiresInSeconds: anthropic.Int(86400),
})
if err != nil {
    log.Fatal(err)
}
fmt.Println(temporary.ID, temporary.ExpiresAt)
```

*Opening.* `os.Open` supplies the bytes. The `File` field of `anthropic.FileUploadParams` accepts an `io.Reader`, and an open file is one. The error is checked first, and the close is deferred after that.

*Wrapping.* `anthropic.File()` receives the reader plus two labels, here `"report.pdf"` and `"application/pdf"`. Those labels become the filename and content type in the multipart encoding of the upload.

*Expiry.* `ExpiresInSeconds` is the field that makes the file temporary, and its number is wrapped with `anthropic.Int`. The value 86400 is one day. This line is the only chance to choose, because an expiry is set at upload and cannot be changed afterward.

*Result.* After the second error check, `temporary.ID` identifies the file and `temporary.ExpiresAt` says when it expires.

One caution applies to the word "temporary". Setting an expiry is not a guaranteed-deletion control, so the listing should not be taken as proof that the data is gone after one day.